A Mac fleet administrator keeps two kinds of rules that decide which software may run: some match a developer's team identifier, and others pin one exact signing certificate. He wants to know which rules need attention before Claude Desktop updates across the design studio's Macs.

Claude Desktop v4.23118.1 (2026-11-09) changed the certificate that signs Claude Code on macOS. The new one is a newer Developer ID certificate of the same Anthropic team, Team ID `Q6L2SF6YDW`. Because the team is the same, his rules that match the Team ID are unaffected and need no edit. The rules that pin the certificate itself do need a change: he adds the new certificate beside the old one, so that the rule holds both.